Half-finished workout plans are reaching users of a marathon training app: weeks one through nine appear, then nothing. The backend recently switched Claude Opus 4.6 to a mode with no fixed reasoning budget, and the cut-off Claude API responses all report a `stop_reason` of `max_tokens`.

That mode is adaptive thinking, and in it `max_tokens` has to leave room for both the thinking and the answer. Two remedies apply. The developer can raise `max_tokens`, or lower the effort level in `output_config.effort`, which controls thinking depth. Both settings appear in the Python call:

```python
client = anthropic.Anthropic()

prompt = "Build a 16-week training plan for a first marathon."

response = client.messages.create(
    model="claude-opus-4-6",
    max_tokens=16000,
    thinking={"type": "adaptive"},
    output_config={"effort": "high"},
    messages=[{"role": "user", "content": prompt}],
)
```

After either adjustment, rerunning a sample of real requests shows whether `stop_reason` still comes back as `max_tokens` and whether plan quality held.